**Q: The form in Claude Code Desktop won't let my scheduled task run more often than hourly. Is one hour a hard floor? Also, where do its MCP servers and permissions come from?**

One hour is the floor only in the forms. When Claude sets the schedule for a Desktop scheduled task, the minimum interval is 1 minute. Ask in a local Desktop session, with a request such as "run the test suite every 30 minutes", and the once-per-hour limit doesn't apply.

As for your second question, a Desktop scheduled task gets its MCP (Model Context Protocol) servers from config files and connectors. Permission prompts are configurable per task, so two tasks can use different permission modes.